One passage in the essay Ms. Lindqvist assigns her twelfth graders is dense, and she is tempted to cut it or hand out a summary. The non-negotiables that Anthropic's `k12-lesson-plan-creation` skill sets for ELA lessons in grades 9–12 exclude both options. They call for full texts at full difficulty: no excerpting around hard passages, no summaries in place of originals, and no pre-explaining.

Two further requirements shape what students do with the essay. Analysis addresses how and why, not just what, meaning the effect on a specific audience in a specific rhetorical context. A counterclaim is expected by grade 11, and rhetorical analysis attends to audience, purpose and context. Her seniors would read the dense passage intact, explain how it works on its audience, and include a counterclaim when they argue.